**The Completed label on a one-off task**

**Completed** is how the web UI marks a one-off Claude Code cloud scheduled task (research preview) after its single run, at which point the task has turned itself off. It can be reused. Open the task's edit dialog on the web and select **One-time** or **Once**, whichever label your dialog shows. Set a new date and time in your local time zone, then save.